# Design note: one webhook receiver for several MCP tenants

This note covers a forward proxy that receives webhook events for several tenants from an MCP server implementing SEP-3415, the MCP Events Extension proposal (created 2026-10-05, status Final).

**Overlapping interests stay separate.** Two tenants may both subscribe to `incident.created` with `{ "severity": "P1" }`. They get distinct subscriptions, because the subscription key holds the authenticated `principal` and the `delivery.url` alongside `name` and `arguments`. The proxy therefore keeps one record, with one signing secret, per subscription and not per event type.

**Routing uses the derived `id`.** The server computes a deterministic `id` over the key (a truncated SHA-256 of its canonical serialization is one option) and returns it from `events/subscribe`. Every delivery repeats it in a header:

```
POST https://proxy.example.com/hooks/client123
X-MCP-Subscription-Id: sub_a3f1c8e2b0d49f7e
```

The proxy reads the header to select the correct secret before it parses the body, and it MUST verify the signature before processing. The `id` only routes and grants no access. It MAY appear in logs, and no method takes it as input, so a tenant that learns another tenant's `id` can do nothing with it.

**Secrets rotate through a refresh.** The client supplies the secret, which is `whsec_` followed by the base64 encoding of 24 to 64 random bytes. To rotate it, the client calls `events/subscribe` again with the same key and a new `delivery.secret`, which replaces the previous value. The key is unchanged, so the `id` and the proxy's routing stay the same. For a short grace window the server SHOULD dual-sign with the old and new secrets, using Standard Webhooks multi-signature, so that in-flight deliveries verify under either secret.